A deployment checklist for a weather data company's forecast-writing assistant has a line that reads "confirm access," with no note on how. The admin accepted Anthropic's terms an hour ago, and the engineer next in line doesn't want to begin cloud work on a guess.

The confirmation is in the Claude Console. On Claude Platform, after a company accepts the Enterprise Frontier Safeguards (EFS) terms, the **Programs** page at platform.claude.com/settings/programs shows **Configure** once access is granted. That label is what the checklist line should name.

With **Configure** visible, a company using EFS, which is in beta, goes on to add cloud resources. Accepting the terms is one of two requirements for EFS to be on; the other is setting up a workspace. A company using only Enterprise Data Controls, which the same terms cover, doesn't need its own storage bucket.